The dpa-review skill in the privacy-legal plugin of Anthropic's claude-for-legal repository closes its core-terms check of a Data Processing Agreement with four items. Audit rights should set method (report vs. on-site), frequency, notice and cost allocation. International transfers should identify the transfer mechanism, supplementary measures and a transfer impact assessment reference. Deletion/return should give a post-termination timeline, certification and a backup carveout; the skill flags "commercially reasonable" deletion as unclear. Liability is checked for whether it falls within the MSA cap or is separate, and uncapped data breach liability is described as existential.